Outstanding conflicts on a new matter stay visible in the litigation-legal plugin of Anthropic's claude-for-legal repository. They are marked prominently in the matter's narrative file `matter.md` and in its log row, and each `/matter-update`, as well as `/portfolio-status`, raises them again until they are resolved. This treatment applies to the `pending` conflicts status, which does not stop the intake. A status of `cleared` lets the intake go ahead without those flags. Both rules are set by the `/matter-intake` skill.